A hardware team led by Dmitri is building a lobby kiosk for a coworking space. Members should be able to connect their Zoom accounts, but the kiosk has no web browser and typing on it is awkward. The Zoom plugin's OAuth guide matches this case to Zoom's Device Authorization Flow. According to the guide, the flow is meant for devices without a browser, such as smart TVs, kiosks and IoT devices, and for devices with limited input capabilities.

It suits the kiosk because the approval happens elsewhere: the user authorizes on a separate device, such as a phone or computer. The grant type, which is the value that names the flow in the token request, is:

```
urn:ietf:params:oauth:grant-type:device_code
```

The guide classes this as a three-legged flow, meaning that a user takes part and authorizes the app.